Before a new setting is written to a law clinic's config, Claude is instructed to display the existing value, request the replacement, describe the downstream effects and get confirmation. That sequence is step four of five. It is preceded by reading the config, presenting the clinic profile in groups with one-line summaries of current values, and asking what to adjust; a short closing message follows it. These steps define `/legal-clinic:customize`, a skill of the legal-clinic plugin in Anthropic's anthropics/claude-for-legal repository.